**Distributing an organization's plugins to Claude Desktop on 3P devices**

An organization that wants its plugins on every device running Claude Desktop on 3P, kept in sync across the Claude and Code tabs, should publish a catalog that lists those plugins. The catalog can live in a git repository or be served over HTTPS, and the administrator adds it to the configuration so that the app handles syncing. This catalog file is `marketplace.json`, and the recommended distribution method built on it is called a plugin marketplace.